# Short Glossary of MCP Tunnel Security Terms

These entries apply to MCP tunnels on Claude Platform, which are in research preview. A tunnel stack runs a proxy and cloudflared in front of upstream MCP (Model Context Protocol) servers, the servers reached through the tunnel.

**Archiving.** The action that invalidates a tunnel's token and detaches its domain. Both published procedures include it: the response to a suspected breach and the routine teardown of a tunnel that is no longer wanted. An admin archives a tunnel from the **MCP tunnels** list in the Claude Console. The breach-response procedure also offers the API as an alternative route.

**`upstream.allowed_ips`.** The setting that forms the proxy's primary defense against SSRF (server-side request forgery). Its value should be the smallest CIDR ranges that still cover the upstream MCP servers, so a range wider than those servers need is a range to shrink.

**Digest pinning.** Referring to a container image by its SHA-256 digest. Images in a tunnel stack should be pinned this way, and pinning comes with a second duty: watching for new proxy releases so that the pinned images stay up to date.

**SSO (single sign-on).** An organization-level control recommended for anyone running tunnels. The Claude Console is where tunnels, federation rules and service accounts are managed. With SSO enabled, the admins who are able to change those objects are subject to the session controls of the organization's identity provider.

Claude Enterprise has separate steps for responding to a compromised tunnel and for removing one.